**Precise caching and quicker first tokens**

An agent that has been running for many turns can get its first token sooner, above all in a lengthy conversation, when each request carries just the new messages. The Claude Messages API offers this as message threads. A different need is exact control over which content gets cached for reuse. Marking individual content blocks with `cache_control` achieves that, and such marks are the explicit cache breakpoints of prompt caching.